**`platforms.<platform>.checksum` in `manifest.json`**

`platforms.<platform>.checksum` holds the SHA256 checksum of one platform's Claude Code binary in a release's `manifest.json`. Once the manifest's signature is verified, hash the binary and compare the result with this value. These commands assume the binary is in the current directory.

Linux:

```bash
sha256sum claude
```

macOS:

```bash
shasum -a 256 claude
```

Windows PowerShell:

```powershell
(Get-FileHash claude.exe -Algorithm SHA256).Hash.ToLower()
```

For an installed native binary, run the command against `~/.local/share/claude/versions/VERSION`, where VERSION is the release being verified.